One shared template generates both the "let through" and "keep out" rules at a solar panel installer, and it writes `"ports": null` into each. The developer wonders whether that value is legal in both cases.

It is legal in only one. These rules are domain entries in the Claude Tag API (beta, for Claude Enterprise organizations only), and `ports` inside `match` lists port numbers from 1 to 65,535. A block entry may set `ports` to `null`, which matches every port. An allow entry's `ports` has to be a list; when it is left out on creation, it defaults to `443`.

```json
{"match": {"hosts": ["old.example.com"], "ports": null}, "action": {"type": "block"}}
```

```json
{"match": {"hosts": ["quotes.example.com"], "ports": [443]}, "action": {"type": "allow"}}
```

In an Anthropic-hosted environment, listing another port doesn't give Claude HTTPS access on it.